# Worked example: five Windows laptops, one Claude Code policy

An administrator delivers managed settings (the organization's enforced Claude Code policy) through several channels and compares five machines.

**Laptop 1** shows `Enterprise managed settings (HKLM)` on the `Setting sources` line of `/status`, so an MDM or OS policy was selected. A Mac would show `(plist)`. Other labels are `(remote)` for server-managed settings from claude.ai or a gateway, `(file)`, `(drop-ins)` or `(file + drop-ins)` for `managed-settings.json` and its drop-in directory, `(HKCU)` for the user-writable registry fallback, `(parent process)` for an embedding host, and `(helper)` for a `policyHelper` configured by the selected MDM or file source.

**Laptop 2** also has the file, listed under `Skipped sources` (v2.1.242 or later): it arrived, but another source was selected. `Partly applied sources` (v2.1.336 or later) would instead mean an Enterprise Admin Console organization sign-in, with some of the source's settings applying alongside the organization's.

**Laptop 3** shows `(remote + file, merged)`. On v2.1.242 or later, that suffix means every managed source is composed and the listed ones were merged. An unlisted lower source may still contribute `env` variables.

**Laptop 4** won't launch. Its HKLM `Settings` value is empty, which fails like a non-string value or one holding no JSON object. Claude Code prints an error naming the source, and a valid policy from another admin source doesn't rescue it. Invalid JSON or a non-object top level in a managed or drop-in file has the same effect, as does a plist that `plutil` calls malformed or that converts to a non-object.

**Laptop 5** has a malformed HKCU value and starts normally, with a notice in `/status` and `claude doctor`. An absent source or an empty managed settings file, read as `{}`, wouldn't block it either.